A security analyst at a retailer wants activity from Claude Desktop on third-party (3P) to show up in the team's SIEM, the platform where they search logs. That platform accepts only its own HTTP ingestion format, and he was about to point the app straight at it.

That won't match what the app sends. The telemetry export of Claude Desktop on 3P needs a receiver that implements the OpenTelemetry protocol (OTLP) over HTTP, in both the protobuf encoding and the JSON encoding. An OpenTelemetry Collector does this by default.

The right arrangement puts a collector in the middle. He runs an OpenTelemetry Collector that receives OTLP and forwards the data to the SIEM, then sets `otlpEndpoint` to the collector's address, not the platform's:

```json
{
  "otlpEndpoint": "https://otel-collector.example.com:4318"
}
```